# Change request: new tunnel CA for two Kubernetes clusters

**Service:** Claude Enterprise MCP tunnel, installed with Helm under the name `mcp-tunnel` in two clusters. We supply the server certificate through `serverCertSecret`.

**Reason:** The certificate authority (CA) behind our certificate is nearing expiry. The tunnel stack doesn't renew it, and requests fail once it expires.

**Preconditions:** The old CA's fingerprint is recorded, and the tunnel has room under its limit of two CAs.

**Planned work**

1. The certificate team creates the replacement in our certificate system. It is a self-signed root CA, dedicated to this tunnel, and it satisfies every one of the tunnel's CA certificate requirements. Its certificate is saved as `ca.crt` in a new directory.
2. First Owner action: add the new CA to the tunnel. No certificate from the new CA is deployed before this.
3. Renew the server certificate from the new CA in both clusters. Renewing only one install is not enough. Check each renewed certificate against the new `ca.crt`.
4. Take the old certificate out of service by restarting the deployment in each cluster:

   ```bash
   kubectl -n mcp-tunnel rollout restart deployment/mcp-tunnel
   ```

5. Let the rollout finish, then list the gateway pods in each cluster and confirm that none of them is old:

   ```bash
   kubectl -n mcp-tunnel get pods -l app.kubernetes.io/component=gateway
   ```

6. Test the tunnel with a tool call.
7. Second Owner action, only after a passing test: revoke the CA with the old fingerprint under **Certificates**.

**Staffing:** An Owner or Primary Owner must be available for steps 2 and 7.

**Risk:** Step 7 breaks requests immediately in any cluster that still uses the old CA.